Opening a Claude Managed Agents memory store, starting or opening a session, and managing deployments are Claude Console actions that one developer role in a Claude Platform workspace can't perform. Downloading and deleting files on the Console's Files page are blocked for it as well. The same role still uses the API and creates and manages API keys. It is called Workspace Limited Developer, and because its limits cover only the Console's interface, it shouldn't be relied on as a security control.